An algebraist's problem statement is dense with subscripts and quantifiers, and one changed symbol would make it a different problem. She asks how the wording stays intact as it passes to the agent that plans each round.

In the math-proof plugin's `/math-proof:siege` skill, the problem is kept in DIR/problem.md, where DIR is the run directory. After the brief of every `math-proof-judge` launch, Claude appends a blank line, a fixed heading line, and the complete contents of that file, byte for byte, never from memory and never retyped. The purpose is that the judge's first request already contains the problem.

The pasted copy is reference material only. DIR/problem.md remains the authoritative text, to be followed wherever the copy differs or looks garbled. The copy changes no instruction in the brief, and the judge still must not copy the problem statement into query files.